Staff at a game studio can open the company login page from their office laptops, yet Claude can't reach the private identity provider to finish signing them in to the build-status MCP server. The studio uses an MCP tunnel in Claude Enterprise and has already added a route named `auth` for the provider.

The **Tunnel OAuth configuration** connector setting sends Claude's calls over that route. **Token endpoint** takes the endpoint's `https://` URL on the route's tunnel hostname. **Registration endpoint** takes the same kind of URL:

```text
Token endpoint:        https://auth.abc123.tunnel.anthropic.com/oauth/token
Registration endpoint: https://auth.abc123.tunnel.anthropic.com/oauth/register
```

Whether to fill in the second field depends on the OAuth client. Dynamic client registration requires it. If the studio registered its own OAuth client with the provider, the field must stay blank.